**Q: Checking my reading of the types in the Claude beta Messages API: `BetaComputerScreenshotInput` is for actually capturing the screen, while `BetaComputerScreenshotConfig` is a separate thing for settings. Is that so?**

Yes, they are separate types with separate roles. `BetaComputerScreenshotInput` is the input of the computer toolset's `screenshot` action, which takes a screenshot of the screen. It appears as the `input` of a `BetaComputerScreenshotToolUseBlock`, where `name` is `"screenshot"` and `toolset_name` is `"computer"`.

`BetaComputerScreenshotConfig` holds the config overrides for the `screenshot` action. The `scroll` action is organized the same way: `BetaComputerScrollConfig` holds its config overrides, and `BetaComputerScrollInput` describes an individual scroll call.